For test data, Anthropic's anthropics/oncall-kit repository on GitHub includes an invented incident written as a brief chat record. An alert fires at 02:24 on 2026-06-01, and a made-up engineer first guesses at a flaky canary, then breaks down the error rate by release tag, diffs the release and checks canary results. The recorded root cause is "canary skipped by pipeline bug; bad build went wide", the fix is a rollback plus a repaired pipeline gate, and metrics return to baseline at +44m. None of it happened. The thread is labeled a fictional test fixture, numbered INC-2037, and stored at `test-fixtures/corpus/threads/INC-2037.md`.